**Q: Before I write field mappings for our log platform, what does a Claude for Government Compliance API response look like?**

It is a JSON envelope with `data` (the page of events), `has_more`, and the paging cursors `first_id` and `last_id`:

```json
{
  "data": [
    {
      "id": "activity_01js0example000000000000",
      "type": "user.signed_in",
      "created_at": "2026-07-01T14:22:09.412Z",
      "organization_id": "org_00000000-0000-0000-0000-000000000000",
      "organization_uuid": "00000000-0000-0000-0000-000000000000",
      "actor": {
        "type": "user_actor",
        "user_id": "usr_00000000-0000-0000-0000-000000000000",
        "email_address": "person@agency.example.com"
      },
      "user_id": "usr_00000000-0000-0000-0000-000000000000",
      "user_email": "person@agency.example.com"
    }
  ],
  "has_more": true,
  "first_id": "<opaque cursor>",
  "last_id": "<opaque cursor>"
}
```

Events carry `id`, `type`, `created_at`, `organization_id`, `organization_uuid` and `actor`, which identifies who performed the action. Each event also has fields specific to its type, such as the role a user was changed to or the name of a created key. Make your timestamp parsing flexible, because `created_at` has up to six decimal places of seconds, or none.